# Decision Guide: Where Did the Zoom Video SDK Linux Bot Stop?

These checks apply to bots built from the "Session Join Pattern" example in the partner-built Zoom plugin, part of anthropics/knowledge-work-plugins.

**Is the project arranged as the build expects?** The CMake file compiles `src/main.cpp` and `src/BotDelegate.cpp`, reads headers from `include` and `include/zoom_video_sdk`, and links from `lib/zoom_video_sdk`. `BUILD_RPATH` and `INSTALL_RPATH` are both `${CMAKE_SOURCE_DIR}/lib/zoom_video_sdk`, and the executable lands in `${CMAKE_SOURCE_DIR}/bin`.

**Did it print "Failed to initialize SDK"?** Then `initialize()` returned a `ZoomVideoSDKErrors` code other than `ZoomVideoSDKErrors_Success`. The program destroys the SDK object with `DestroyZoomVideoSDKObj()` and exits.

**Did it print "Failed to join session" right after joining was attempted?** In `main.cpp`, that message means `joinSession()` gave back a null `IZoomVideoSDKSession*`. This exit does more teardown: `cleanup()` first, `DestroyZoomVideoSDKObj()` second, then the delegate is deleted and the program returns 1.

**Is it running while `onSessionJoin` never fires?** Look at the main loop. According to the example, the SDK dispatches events through Qt/GLib internally, so a GLib main loop is mandatory. A `while (running) { sleep(); }` loop delivers no SDK events.

**Is there no audio on headless Linux?** Compare the session context with the example's headless settings:

```cpp
session_context.videoOption.localVideoOn = false;  // Headless bot
session_context.audioOption.connect = true;
session_context.audioOption.mute = false;
// session_context.virtualAudioSpeaker = new VirtualSpeaker();
```

The virtual audio speaker is the suggested fix, but uncomment that last line only if a `VirtualSpeaker` class exists in the project.